**Q: Had Jared Sires been aiming for a product manager job at Anthropic all along?**

His own comments suggest the role was unexpected. In Anthropic's June 5, 2026 article about his work, Sires said he would have been "pretty surprised" to hear a year earlier that he would be a go-to-market product manager at Anthropic. His explanation: "I never had the technical chops to be in these conversations." He said that with Claude he could design and build things that improved his own day-to-day workflows and also those of his broader team. He added that this left him space to work more creatively and strategically.